A multi-page document does not need one request per page. All page images can share a single user message, placed ahead of the instruction text, as in this Python list built from `base64_encoded_pngs` (the encoded pages) and `haiku_prompt` (the extraction instructions):

```python
content = [
    *[{"type": "image", "source": {"type": "base64", "media_type": "image/png", "data": png}} for png in base64_encoded_pngs],
    {"type": "text", "text": haiku_prompt},
]
```

That images-then-text ordering fills the message's `content` field in "Using Haiku as a sub-agent", a March 13, 2024 Claude Cookbook recipe that sends Apple earnings reports to Claude Haiku 5.5 over the Claude API.